**I believed old thinking blocks were harmless history. Why would moving a Claude conversation to a new message thread with different tools return a 400?**

Changing `system` or `tools` invalidates the `thinking` and `redacted_thinking` blocks already in the conversation on Claude Fable 5.2, Claude Mythos 5.2, Claude Fable 5.1, Claude Mythos 5.1, Claude Opus 5.6, Claude Opus 5.5, Claude Sonnet 5.6, Claude Sonnet 5.5 and Claude Haiku 5.5. Message threads (beta) require a new thread for such a change, whether through a new SDK thread helper or a new beta tool runner, and its create request carries the full conversation. With the invalid blocks included, that request can fail with a 400. Remove every block of both types before sending. The cost is that the model replies without that earlier reasoning.